Could a stranger sign in, or a token slip past a deny rule, once self-hosted Claude Managed Agents has been upgraded from 0.17.0 or earlier? Both are possible. The first risk, along with a server that might fail to start, comes from an issuer used by other organizations too, such as GitHub Actions or Google; the remedy is restricting who receives a role. The second affects services that verify agent tokens: until their rules cover the new claims, tokens pass a deny rule written on `sub`.